Mara writes a small Swift timer app on her Mac. Claude Code produces the code quickly, but after every change she leaves the terminal, starts the app, presses each button herself and describes what she saw. She wants the assistant that wrote the code to try it out too.

Computer use in the Claude Code CLI covers this. It lets Claude open apps, click, type and see the screen on macOS, operating the machine as a person would. Within one conversation, Claude can write the code, compile the Swift app, launch it, click through every button and take a screenshot of the result. Mara needs macOS 14 or later and an interactive session. The feature is offered on Pro, Max and Ultra plans and is in public beta on Team and Enterprise. It stays off until she enables the built-in `computer-use` server through `/mcp`.